**Q: First install, nothing deployed in `cma` yet, and I want the egress gateway. Should I bring up self-hosted Claude Managed Agents sandboxes with open internet, then flip the mode?**

Skip the intermediate step and start with the gateway. Follow the egress gateway setup for Kubernetes, and in its last `helm` command replace `upgrade` with `install`, because the sandboxes aren't installed yet.

Flipping later has a real cost. Any change of `egress.mode` to or from `closed` or `gateway` makes existing sandboxes stop working, and replacing those sandboxes deletes their `/workspace` files. A move from `publicInternet` to `gateway` counts as such a change. Decide on the mode in `cma-values.yaml` before real sessions run, while no sandbox holds files that you need.